The `thinking-binding-controls-2026-08-01` beta header makes dropped thinking blocks visible on the Claude API and on Claude Models on Google Cloud (Google managed). Claude Fable 5.2 and Claude Mythos 5.2 thinking blocks work only in the account that produced them or a linked one, and the API drops those that another account sends. With the header set, the response's `input_transformations` field lists each such block with this reason:

```
reason: "organization_binding_mismatch"
```